Marcus, a paralegal on an M&A team, has connected a new outside tool and wants the corporate-legal plugin's record of available connections to reflect it. His practice settings are already complete, so a second interview would waste his time.

In Anthropic's claude-for-legal GitHub repository, the corporate-legal plugin's cold-start-interview skill has a flag for this:

```
/corporate-legal:cold-start-interview --check-integrations
```

With `--check-integrations`, the skill tells Claude to skip the interview and re-run only the `What's connected?` check from Part 0, the opening part of the interview that covers role and integrations. Claude is then told to rewrite the `## Available integrations` table in the plugin's config file, `~/.claude/plugins/config/claude-for-legal/corporate-legal/CLAUDE.md`. Marcus gets an updated table without being asked the module questions again.